A limit reset, the occasional offer that restores usage on eligible Claude plans, leaves the weekly schedule alone. Whether it is a five-hour reset, a weekly reset or a Fable limit reset, using it doesn't move the moment at which weekly limits renew. Those limits continue to reset on their usual day and time.